**Refining Claude Tag's untagged replies**

Claude Tag's untagged replies, the ones Claude posts without an @-mention, can be narrowed when they make a channel noisy. The first thing to try is more specific guidance, sent as a message in the channel:

```
@Claude answer questions about our decisions and the work we're doing. Skip scheduling.
```

This refines what Claude responds to through the channel's notes.